# Upgrade checklist: Claude Opus 5.5 to Claude Opus 5.6 with background compaction

Use this checklist when an application depends on background compaction and you plan to change its model from Claude Opus 5.5 to Claude Opus 5.6. Background compaction is the beta Messages API feature (header `compact-2026-09-04`) that builds a conversation summary while new turns continue, then swaps the summary in. Its model support varies by platform, and these two models differ in reach.

**1. Note what you have today.** Opus 5.5 is one of six models listed for the beta on every supported platform. The other five are Claude Opus 5, Opus 4.8, Sonnet 5.5, Sonnet 5 and Haiku 5.5.

**2. Sort your deployments.**

| Platform | Opus 5.5 | Opus 5.6 |
| --- | --- | --- |
| Claude API | Listed | Listed |
| Amazon Bedrock | Listed | Not listed |
| Amazon Bedrock (bedrock-runtime) | Listed | Listed |
| Claude Platform on AWS | Listed | Listed |
| Claude Models on Google Cloud (Google managed) | Listed | Listed |
| Microsoft Foundry (hosted on Anthropic) | Listed | Listed |
| Microsoft Foundry (hosted on Azure) | Listed | Not listed |

**3. Hold back Amazon Bedrock deployments.** That platform has 11 models for the feature: Claude Fable 5.1, Fable 5, Mythos 5.1, Mythos 5, Opus 5.5, Opus 5, Opus 4.8, Opus 4.7, Sonnet 5.5, Sonnet 5 and Haiku 5.5. Stay on one of them to keep background compaction there.

**4. Hold back Azure-hosted Foundry deployments.** Its list is the shortest, at seven models: Claude Opus 5.5, Opus 5, Opus 4.8, Sonnet 5.6, Sonnet 5.5, Sonnet 5 and Haiku 5.5. It includes no Fable or Mythos model, and Opus 4.7, Opus 4.6 and Sonnet 4.6 are absent along with Opus 5.6.

**5. Upgrade the other five.** Each of the remaining platforms lists both Opus versions, all in beta status.